**Question:** Post-tuning retest in a Claude cost search: how many configurations, and what counts as a win?

**Answer:** Exactly one. After the prompt climb, the "down-left" re-probe runs a single cheaper cell, where a cell is a model paired with an effort level. Choose either one effort notch lower, or one model tier lower at the effort that just passed. It wins only if it passes your eval at a cost under the incumbent's, the incumbent being the configuration you currently hold. In that case it becomes the configuration that the final confirmation run tests. Otherwise the incumbent stands and goes to the confirm. Either way the search is not reopened, so a miss is no reason to try further cells.